A voice-menu builder on Claude Platform has this rule in a draft design: any account with a profile record gets no-retention handling. Its buyers include hobbyists, restaurants and a reseller that serves Claude to its own clients.

The rule is too broad for zero data retention (ZDR). On the Claude models that a company's ZDR terms cover, three limits apply:

- ZDR may be offered only to eligible business customers, and not every end customer is eligible.
- Having a user profile doesn't make an end customer eligible.
- An end customer that serves Claude to its own customers can get ZDR only for its internal use.

So the hobbyists aren't business customers, and each restaurant needs an eligibility check regardless of its profile. If the reseller is eligible, its internal use can get ZDR, while the traffic it serves to its clients cannot. Requests from non-eligible end customers get standard data retention.